**Headers of Upload File (`POST /v1/files`)**

The Upload File method of the Claude API, one of the beta Files methods, lists three request headers and marks each of them optional:

- `anthropic-version` takes a string, for example `2026-10-21`.
- `anthropic-beta` takes an array of `AnthropicBeta` values.
- `anthropic-workspace-id` takes a string.

Of the three, `anthropic-beta` is the only header whose type is an array.